"Nobody here has ever registered this bucket," says the developer of a catering firm's menu-planning bot. Yet Anthropic's response suggests that someone has.

She is setting up External Storage on Amazon S3 through the Admin API, as customer-owned storage for Enterprise Frontier Safeguards (beta). Her `error.details.failed_checks` holds a single object with `check` set to `already_registered`. That result has two meanings: another Anthropic organization has used part of this setup, or the bucket name is in use in a different AWS account.

An organization that no longer exists isn't ruled out, because External Storage of a deleted organization can still count as one of these uses. The firm's old trial organization is therefore worth asking about. The attach request can fail on this check too. There, if the IAM roles have fixed names, it can also mean that another organization has used this AWS account.